An empty "Reason" column puzzles the developer of an internal review tool at a news publisher. Reviewers insist that they typed explanations when signing off on Claude security items, but the imported data shows none.

Both accounts are accurate. On the Security posture page in claude.ai, a person records an attestation, a statement of how the organization stands on a recommended control. The page can ask a question at that moment and sometimes requires an answer, which it stores as the attestation's comment, up to 2,000 characters.

The Compliance API does not return that text. An Activity Feed activity never includes the comment or shows that one exists, and the current-results endpoint returns no comments either. The developer should drop the column and should not read its blankness as proof that a reviewer gave no reason.